Recommended connectors in Claude enterprise search (Team and Enterprise plans) link the "Ask Your Org" project to work services. If one can't be connected, run four checks. An Owner must have enabled the connector at the organization level. The user needs an active account with the service. The organization's policies must not block third-party integrations. The authentication flow has to be completed properly. If problems persist, contact the administrator or IT department.